An application that sends the same prompt content to the Claude API again and again can cache that content and reuse it. Anthropic put the gain at up to 90 percent off costs and up to 80 percent off latency when it released the capability in beta on August 14, 2024. The feature is prompt caching, and the beta header requirement for it ended on December 17, 2024.